A front-end developer restyling Anthropic's email-agent demo needs to know what a list of search results should look like. The file `email-agent/agent/CLAUDE.MD` in anthropics/claude-agent-sdk-demos includes a sample output template:

```markdown
Found 3 matching emails:

- **Quarterly Report Q4** from finance@company.com [email:<d0c43898-d632-3779-b1d1-a2ac8f72d428@company.com>]
  *Sent: 2024-01-15 10:30 AM* | 📎 Has attachments

- **Invoice #2024-001** from billing@vendor.com [email:<f8e91234-a876-4321-b098-c3d2e1f09876@vendor.com>]
  *Sent: 2024-01-14 3:45 PM* | 📎 Has attachments
```

The template opens with a count of matching emails. Each email is then a bullet holding the subject in bold, the sender's address and the `[email:...]` reference, which carries the message ID and is clickable in the demo's UI. A second line gives the sent date and time in italics, followed by a paperclip and the note "Has attachments". The developer can style the results view around those parts.